**When Anthropic published its how-to guide for Skills, were Skills in Claude.ai still tied to each person's own account?**

Yes. As of the November 19, 2025 article "How to create Skills: Key steps, limitations, and examples", Skills in Claude.ai were individual to each user, and org-wide management and sharing capabilities were described as coming soon. In the meantime, Anthropic suggested a shared document repository of skill specifications. To get started, the article told Claude.ai users to enable Skills in Settings → Features, create a first project at claude.ai/projects, and try combining project knowledge with Skills on an analysis task.